At an advertising agency, a developer waves through every Claude action on a connected outside service, reasoning that Anthropic must have approved it. She also skips calls that show no server address, assuming they go nowhere.

Neither assumption holds in Inference hooks, the Claude Enterprise-only feature that sends tool calls to an organization's AI security server for a verdict. A `tool_info.type` of `"third_party"` says the tool is on a server Anthropic knows of, such as a connector or an MCP server. It doesn't say Anthropic vetted that server.

Only some of these tools include `origin`, which holds the scheme, host and non-default port of the server's URL. That address can be private or local, even `localhost`. When `origin` is missing, the address is unknown, which is different from safe. Her rule should allow by address only when `origin` matches and `verified_origin` is `true`.